**Briefing: Carta Healthcare and the Lighthouse platform**

On April 8, 2026, Anthropic published "How Carta Healthcare gets AI to reason like a clinical abstractor." The piece appeared in "How startups build with Claude," a series that was new at the time and that highlights how hypergrowth organizations are transforming their industries with AI. It sets out engineering lessons from building Lighthouse and argues that context engineering, the work of controlling what information a model receives, matters as much as model capability when building AI-powered systems at scale.

*The company.* Carta Healthcare works in clinical data management. It was founded in 2017, and its CEO is Brent Dover. The article lists its stack as Claude in Amazon Bedrock and reports 10x growth in the previous three years, with more than 125 hospitals supported.

*The product.* Lighthouse is Carta Healthcare's platform for clinical data abstraction, which means turning patient records into data ready for submission to a clinical registry. That work is done by trained specialists called abstractors, and Lighthouse uses Claude to reason across clinical documentation the way such an abstractor would. The article does not say which Claude model version Lighthouse runs.

*How abstractors stay involved.* The article states that Lighthouse "isn't a black box." Each data point the platform extracts comes with the supporting evidence and Claude's rationale, both visible to the abstractor. Abstractors can therefore validate a finding and apply their own clinical judgment instead of simply accepting the output. According to Anthropic's account, building trust with abstractors came down to this transparency.